**Chat and Cowork unified: excluding members with a custom role**

Chat and Cowork unified, the Enterprise setting for the new unified Claude experience (chat and Cowork combined), can be turned off on a custom role to keep members out. Admins move those members into that role before enabling the organization setting, then clear the role in the list that opens, since every eligible role starts selected. A newly created role begins on All capabilities, which includes the feature. If the organization is still on by default instead, eligible roles (those with Chat and code execution) get it on December 8, 2026, even where it was turned off.